# Runbook: cutover day for Claude Code group-based settings

**Scope.** An Enterprise organization without HIPAA enabled has prepared group configurations (one set of Claude Code server-managed settings per group of members) and is about to turn them on. An Owner or Primary Owner performs the console steps on claude.ai.

**Cut over.** Up to this point, members still receive the organization-wide configuration. On **Organization settings > Claude Code > Managed settings**, use the banner at the top: click **Switch to group-based configurations**, then confirm. Allow about an hour for members to receive their configurations. Keys that apply only at the next launch fall outside that window.

**Verify permission rules.** Have a test user restart Claude Code and run `/permissions`, which lists that user's effective permission rules. Compare them with the rules in the configuration the user should have.

**Verify the fetch on a machine that looks wrong.** With Claude Code v2.1.248 or later, the user runs `claude doctor` and reads the `Managed settings (remote)` line.

| The line reports | What it adds |
| :- | :- |
| Delivered settings loaded | Nothing further |
| No server-managed settings configured for the organization | Nothing further |
| Fetch failed | The cause, and whether a cached policy still applies |
| Fetch skipped by Claude Code | The reason |

A fetch that is still running is reported as in progress.

**Roll back if needed.** Return to the same banner and switch to organization-wide mode. If an organization-wide configuration exists, it applies again. The group configurations survive the rollback.